**Where to put a request for shorter advice**

To get a focused starting point instead of a long plan from a consulted model, write the request in the user message and speak to that model directly. No other prompt location Anthropic tried worked as well for trimming output from Claude Platform's beta advisor tool (`advisor_20260301`), in which an executor model consults an advisor model. Your agent framework only has to add the text one time as a prefix and leave it in place:

```text
(Advisor: please keep your guidance under 80 words. I need a focused starting point, not a comprehensive plan.)
```